A sheet-music transcriber in Python lets Claude store each arrangement through a tool taking two strings, `path` and `contents`. The developer checks every input against the tool's schema and considers the write safe once that check passes.

With Claude API tools, schema validation is not path validation. A value like `../../settings.txt` is a perfectly good string, so it matches the schema while pointing outside the project. The `path` that Claude supplies is untrusted model output, and the application must confine it to a project root before writing.

```python
from pathlib import Path

ROOT = Path.cwd().resolve()

def write_file(path: str, contents: str) -> None:
    target = (ROOT / path).resolve()
    if not target.is_relative_to(ROOT):
        raise PermissionError("path is outside the project root")
    target.write_text(contents)
```

The schema check stays as well when the tool sets `eager_input_streaming`, which streams input as it is generated, because the server then no longer validates that input.